ALL Accor is a plugin in the Claude marketplace, listed at claude.com/marketplace/plugins/all-accor with the summary "Search and book Accor hotels". The listing carries an "Add to Claude" link. To use it, a person describes the experience they are looking for in the ALL Accor app using Claude. The hotels it covers are those of Accor, whose brands named in the listing include ibis, Novotel and Sofitel.